After an hour spent checking firewalls and DNS, the developer of a Java library-catalogue search tool still gets a 403 on every question sent to Claude. He suspects the calls never leave the building.

They do leave. On Claude Platform on AWS, the Anthropic-operated route to the Claude API through AWS, a 403 means the request reached the server. It also isn't the sign of an absent setting, because a missing region or `workspace_id` would have thrown while the client was being built:

```java
AnthropicOkHttpClient.builder().backend(AwsBackend.fromEnv()).build()
```

Two things deserve a check. First, the workspace ID may be present but wrong, so he should compare `ANTHROPIC_AWS_WORKSPACE_ID` with the intended Claude workspace. Second, the principal, meaning the AWS identity making the call, may lack an IAM action that the request needs.